A bicycle repair shop owner named Tomasz spends money on search ads every month but cannot tell which parts of the spending bring in bookings. He suspects some of it produces clicks and nothing else, and he wants to see the numbers laid out.

Windsor.ai for Search Ads, a Claude marketplace plugin made by Windsor.ai, comes with tools built for search advertising. It offers per-platform reports, a search terms report and a wasted spend report. With them Tomasz can find search terms and ad groups that spend without converting, meaning they cost money without leading to the action he wants. He can also check Quality Score, impression share and budget pacing, and compare campaigns with one another. These tools work on Google Ads, Microsoft Ads (Bing Ads) and Yahoo! JAPAN Ads from inside Claude.